**Q: Trying to change human review on one workspace. The exception for API keys is already on and I'm using our Console Admin API key. What am I missing?**

You need a different credential. In Claude's Admin API, a workspace's human review and its External Storage are set by sending `inference_data_privacy` in either of these requests:

```
POST /v1/organizations/workspaces
POST /v1/organizations/workspaces/{workspace_id}
```

A Console Admin API key can't do that even with **Allow API keys to perform sensitive actions** on, because the key doesn't belong to a user or service account. Send an access token with the `org:admin` scope instead. If `ANTHROPIC_API_KEY` is also set, unset it, since the SDK and the `ant` CLI send the key when both are present. A tool limited to API keys can use an organization-scoped personal key or service account key while the setting is on.